A nonprofit's fundraising officer wants to study donation trends, but Claude has no connection to the organization's database. She can export spreadsheets, and she can run a query if someone writes it.

The `/analyze` skill in Anthropic's Data Analyst plugin has a path for this case. When no data warehouse is connected, it tells Claude to ask the user for data in one of three ways: paste query results directly, upload a CSV or Excel file, or describe the schema so that Claude can write queries for the user to run. The schema is the layout of tables and columns.

If she chooses the third way, the skill tells Claude to use the `sql-queries` skill for best practices specific to her database's SQL dialect. She runs the queries manually and brings back the results. Once the data is provided, the skill has Claude proceed with the analysis.